A developer newly hired at an automation firm opens Claude Code to work on the company's plant model and realises he has not yet linked it to the server or signed in. The Timebase Atlas plugin on the Claude marketplace has a component for this situation, named connect. It connects Claude Code to a Timebase Atlas MCP server, and it also fixes a connection that is not working. The listing says to use connect when the user wants to add, set up or sign in to Atlas from Claude Code. If his connection breaks a week later, the same component is the one that handles the repair.